Moving to a newer Claude version opens two routes to savings. The move itself took as much as 40% off typical workloads in Anthropic's tests and as much as 87% off each solved task on a coding benchmark, with no loss on SWE-bench Pro or Terminal-Bench 3 and gains on most upgrades. Still, two upgrades were costlier in some tests, and one research benchmark fell for Claude Fable 5.2. The other route gave 14% on both upgrades tested, fewer tool rounds, no quality loss and a gain on one: a prompt audit against the current model.